A managing partner at a mid-sized fund notices that her staff spend much of each day on repetitive chores and wonders how an AI system should fit into the firm without taking over the choices people are paid to make. Anthropic's guide "The AI investment firm" addresses this in its chapter "The new operating model." According to Anthropic, the working day of any team in a financial firm contains routine work alongside decisions that need human input. Before AI, people had to handle both. Now Claude can take on the routine work, and people can concentrate on decision-making and on work that requires judgment. The chapter presents this as the same working day, seen before and after Claude takes on the routine part.